"We trust no eval" is how one research leader describes a way of judging new AI models that puts human developers ahead of scores. Each model spends a real working day with the developers who have the best taste in code, and it passes only if the output is code they would keep. The practice grew out of seeing models top a benchmark and then collapse in real use. The speaker is Silas Alberti, SVP of Research at Cognition, the company that builds Devin.